Can a single generated file be deleted through the Claude Compliance API? It depends on how the file is identified in the chat message's `generated_files` array, which holds IDs of two forms. One form has its own documented steps, those for content that remains after a delete, and it is `claude_file_...`. The other form offers no way to delete the file by itself, and it is `claude_gen_file_...`. Read the ID's form first and choose the handling from it.